**Live translation in Claude**

Live translation is the Claude feature for talking in person with someone who speaks another language, and it is used on a phone. Its purpose differs from that of choosing a language in voice mode, which sets the language a user speaks with Claude. When the goal is a face-to-face conversation with another person across a language gap, live translation is the feature to use.